While reviewing records of desktop extension approvals, an analyst named Tomás wants to sort them by which wording of a legal notice each approver accepted. His draft report also calls the fingerprint in each record proof that the official text was displayed.

The field he is looking at is `content_hash`, found in each `attestations` entry of a `desktop_extension_allowlisted` activity in the Compliance API feed (`GET /v1/compliance/activities`). That activity marks an extension's addition to an organization's allowlist. The hash is a digest of the legal text that was accepted, and it identifies the version of that text, so it suits his sorting.

The word "proof" has to come out of the report. The value is stored as the actor's client reported it, and it is not verified against a known document.